**Q: I heard Claude Code's system prompt got cut by more than 80%. True?**

Yes, for more advanced models. Anthropic reported in its October 22, 2026 article "Building agents: When to fold subagents into your main agent loop" that it reduced Claude Code's system prompt for more advanced models by over 80%. The reduction included cuts related to progressively disclosing skills and tools, the technique in which an agent sees short descriptions and the full skill or tool loads only when needed. Anthropic says those cuts were part of the reduction, and does not attribute the whole figure to them. It cites Claude Code to support its point that progressive disclosure prevents context bloat.